**Q: My schema has constraints the Claude API won't take for structured outputs. In Python, can I have them converted but still look over the result before anything is sent?**

Use `transform_schema()` from the `anthropic` package. It moves constraints that the API doesn't support into field descriptions and hands the transformed schema back to you. The input can be a raw JSON schema or a Pydantic model.

The difference from `client.messages.parse()` is what you're after: `transform_schema()` returns the schema and doesn't send it. You can inspect the result, edit it if needed, and then place it under `schema` in `output_config.format`, with `type` set to `"json_schema"`, so that Claude's response follows it.